Each Claude API version comes with one promise and four reservations. The promise is that Anthropic preserves the existing input parameters and the existing output parameters of that version. The reservations are changes that Anthropic may still make while the `anthropic-version` header value stays the same:

* adding optional inputs
* adding values to the output
* changing the conditions for specific error types
* adding variants to enum-like output values, meaning outputs drawn from a set of named options